State-changing tools need care during a caching test. If a Claude API request gives the model a tool that posts messages or edits records, sending that request as a test can make the tool run, and the test sends the request two times. A scratch environment is the right target in that case. The rule applies to the cache probe, the disposable script that repeats a byte-identical request to check prompt caching through its usage meters.